A neighbourhood bicycle shop has a chat helper on the Claude API that can look up whether a part is on the shelf. It tends to run that lookup when customers only want repair advice. The tool's whole explanation reads "parts data".

That explanation is the `description` field of the tool definition, and Claude depends on it heavily to work out when a tool applies and how to use it. The developer should write it in detail and cover both points:

```json
{
  "name": "check_part_stock",
  "description": "Check whether a bicycle part is in stock. Call this when the customer asks if a specific part is available to buy. Pass one part name per call.",
  "input_schema": {
    "type": "object",
    "properties": {
      "part": {
        "type": "string",
        "description": "Part name, e.g., 9-speed chain"
      }
    },
    "required": ["part"]
  }
}
```

The second sentence states the trigger condition, and the third explains usage. The `part` property carries its own description as well.